**Q: The Claude course I'm taking starts with getting an API key and checking my credit. We use Claude Models on Google Cloud (Anthropic managed), and I can't find a key anywhere. What am I missing?**

Nothing is missing. This service doesn't use API keys, and it bills through Google Cloud, so skip every step in a course or Claude API sample that gets a key, stores a key, or checks for credit. In Claude Code courses, also skip any step that logs in to an Anthropic account, because Claude Code reaches Claude through your Google Cloud project. You still need to adapt Python samples: wherever one creates `anthropic.Anthropic()`, use `from anthropic import AnthropicGoogleCloud` and `AnthropicGoogleCloud()` before running it.